Grader scores in a prompt evaluation workflow for Claude typically run on a scale from 1 to 10. The grader, which assesses each of Claude's answers against the original question, gives a 10 to a perfect answer, while lower numbers indicate room for improvement. In an illustrative case, a grader might rate a math answer 10 (perfect), an oatmeal answer 4 (needs improvement) and an answer about the Moon's distance 9 (very good).